**If an admin switches off web fetch for the org, do running Claude Managed Agents sessions die?**

They don't. Web fetch has organization-level settings on the Capabilities page of the Claude Console, and those settings extend to the `web_fetch` tool in Claude Managed Agents sessions (beta header `managed-agents-2026-04-01`). Once an administrator turns web fetch off there, a `web_fetch` call comes back to the agent as an error result in place of page content. The failure stays at the level of the tool call, and the session carries on. When fetches return errors while the session is otherwise alive, the Capabilities page is one place to check.